**After a Zoom Meeting SDK bump in a React Native app, I should test both joining and hosting, and check each platform on its own. Correct?**

Yes, that matches the version drift guidance in the Zoom plugin, a partner-built Claude plugin in Anthropic's knowledge-work-plugins repository. It says to re-test both the join flow and the host-start flow after an SDK bump, so a passing join test covers only one of the two. It also says to validate platform-specific flags for Android and iOS separately, which means that a check on Android does not stand in for a check on iOS, or the reverse.